**Managing how Grafana alert rules are defined**

To list, add, change or remove a Grafana-managed alert rule, as opposed to checking whether it is firing, a caller works with rule definitions. Fetching, updating or deleting one rule means sending `GET`, `PUT` or `DELETE` with that rule's UID in the path, while listing every rule or creating a new one uses the bare collection. The grafana-api skill in `anthropics/claude-tag-plugins` documents these as the provisioning endpoints at `/api/v1/provisioning/alert-rules` and `/api/v1/provisioning/alert-rules/{uid}`, and warns that live state is not part of what they return.